**Q: Am I right that `matter-workspace` in the Corporate Counsel Plugin is meant for firms with several clients rather than a single in-house department?**

You're right. Anthropic's Corporate Counsel Plugin (`corporate-legal`, in claude-for-legal) marks this command as for multi-client private practice only:

```
/corporate-legal:matter-workspace
```

The command manages matter workspaces and offers five operations: new, list, switch, close and none. With them you create, list, switch between and close workspaces. Each workspace isolates a client or matter so that context does not leak across them, which means work for one client stays separate from work for another. The underlying skill carries the same name, matter-workspace.